A survey by Protiviti, cited in Anthropic's Code Modernization Playbook, found that nearly 70% of organizations named technical debt as a primary inhibitor of their ability to innovate. The playbook describes the survey as recent. It uses the result to open its discussion of rising technical debt and security risks, one of three trends that it says block digital transformation.